The connector usage endpoint of the Claude Enterprise Analytics API reports how a Claude Enterprise organization adopts connectors, and it normalizes connector names across sources. Different spellings of the same connector appear under one name. For example, `Atlassian MCP server`, `mcp-atlassian`, and `atlassian_MCP` are all reported as `atlassian`.